**Employment law work that depends on where a company operates**

An in-house legal team reviewing a hire or a termination, drafting a policy, updating a handbook or answering a wage and hour question needs to account for differences between states. Anthropic publishes a plugin built on that idea: during its initial cold-start setup it learns the company's jurisdictional footprint, meaning the states the company is in and how each one differs. It is the Employment Counsel Plugin, found as `employment-legal` in the anthropics/claude-for-legal repository on GitHub.